The `trial_checklist_condense` prompt in the Clinical Trial Forecast skill names two inputs for Claude to read. One is every file in the folder `analyses/{{nct}}/items/`, where `{{nct}}` stands for the trial's NCT id. The other is the registry summary in `trials/{{nct}}.json`, specifically its `classification` and `index_row`. Inside the items folder, each answered item has one JSON file, which holds the question, a structured answer, `answer_markdown`, a confidence, sources and gaps.